An internal-tools developer is writing a local MCP server that gives Claude Code extra tools. His server has to know which project folder it serves, and he is tired of restarting Claude Code whenever he edits the server's configuration.

Claude Code 2.1.139 addressed both. MCP stdio servers receive `CLAUDE_PROJECT_DIR` in their environment, matching what hooks get, so his server can read the project directory from that variable. Plugin configs can also reference `${CLAUDE_PROJECT_DIR}` in commands.

After editing `.mcp.json`, he runs `/mcp` and chooses Reconnect, which picks up the edits without a restart. If reconnecting fails, it shows the HTTP status and the URL. The same release also enabled reconnect retry on transient failures for remote MCP servers for all users.